The pre-run reconciliation for a Claude Managed Agents session consists of three checks, made before the session is created. First, every action in the task maps to a configured tool or MCP server. Second, every MCP server has a credential in a vault. Third, every file the task references is mounted and every host it references is reachable. A session that lacks a tool, credential, data mount or context discovers the gap only mid-run, then flails and gives up, even when the request was clear.